**Zig to Rust: the memory management gap**

Manual memory management was the language gap in Bun's Zig-to-Rust migration with Claude Code, according to Anthropic's July 16, 2026 article, which notes that C and C++ work the same way as Zig. In this Zig example, only the comment tells the caller to free the buffer:

```zig
fn readConfig(allocator: std.mem.Allocator) ![]u8 {
    const buf = try allocator.alloc(u8, 1024);
    // ...fill buf...
    return buf; // caller must free this — but only the comment says so
}
```

A caller that forgets `defer allocator.free(buf)` still compiles, and the leak surfaces only at runtime. Rust moves ownership to the caller, drops memory automatically, and refuses to compile use-after-move or a double free.